**Quick runbook entries for stuck MCP tunnel pods?**

*I'm writing on-call notes for our Claude Enterprise MCP tunnel on Helm. What do I check for `CreateContainerConfigError`, `Init:0/1`, `Pending`, and running-but-unready?*

Match the status of a new pod in the stalled rollout:

- `CreateContainerConfigError`: check that `tunnel.connectTokenSecret` names a Secret containing a `connect-token` key.
- `Init:0/1`: if the server certificate's Secret, or one of its keys, is missing, run setup again or create `tunnel-tls` again.
- `Pending`: make sure the cluster has room for the pod that a rollout adds.
- `Running` and not Ready: investigate both why the tunnel client never connects and whether the tunnel is at capacity.

Mark these as urgent, because old pods serve only until they restart.